The connector priority matrix in the `smb-onboard` checklist of Anthropic's Small Business plugin gives each headache two tool categories and a prove-value recipe. Customer follow-up maps to CRM then mail with `lead-triage`, the growth quick-win that ranks who to call back first. Hiring or job posts maps to mail then calendar with `job-post-builder`. Staying organized maps to Desktop folder setup then mail, with a Desktop folder structure demo. Scheduling overload maps to calendar then mail with `business-pulse`.